**Do I have to restructure my tools or prompt to avoid multi-call responses?**

My Python handler for the Claude API processes a single tool call per turn, and two-city weather questions worry me. Should I split such questions up myself?

**Answer:** You can leave the tools and the message alone. One extra argument to `client.messages.create`, `tool_choice`, does it:

```python
client = Anthropic()

response = client.messages.create(
    model="claude-opus-5-6",
    max_tokens=1024,
    tools=[
        {
            "name": "get_weather",
            "description": "Get the current weather in a given location",
            "input_schema": {
                "type": "object",
                "properties": {"location": {"type": "string"}},
                "required": ["location"],
            },
        }
    ],
    tool_choice={"type": "auto", "disable_parallel_tool_use": True},
    messages=[
        {
            "role": "user",
            "content": "What is the weather in San Francisco and New York?",
        }
    ],
)
print(response.content)
```

Although the question names two cities, Claude Opus 5.6 calls at most one tool in the response. It may also answer in plain text with no call.